Binder Gauntlet, Anthropic's Claude Code skill for binder design, produces a panel of about 30 de novo miniprotein designs, each 50 to 120 residues long. Six items accompany every design: its sequence, a model of the designed complex, the site it targets together with the reason for choosing that site, interface-confidence scores from at least two structure-prediction programs, a check that those programs agree on the pose, and a structural-cluster label.